A DevOps engineer added his company's plugin marketplace to Claude Code with the `--sparse` option, naming only the folders he needed from a big repository. Afterward, one plugin lacks the helper scripts that live in a git submodule under its folder, and he suspects an outdated Claude Code.

The version is not the cause. When a marketplace is added with `--sparse`, or its marketplace source sets `sparsePaths`, Claude Code checks out only the directories named there and fetches no git submodule at all. Versions before v2.1.295 do the same, so upgrading or downgrading changes nothing.

To get the scripts, he needs the marketplace added without `--sparse` and without `sparsePaths`. Claude Code v2.1.295 or later then fetches a submodule located anywhere under a subdirectory plugin's directory.